At a regional newspaper, the headline assistant, the archive search and the comment summarizer all call Claude, each from its own workspace. The platform lead wants trace data for two of the three sent to the newsroom's monitoring system, and she wants to arrange it centrally.

What she needs is OpenTelemetry API tracing, one of the two tracing forms on Claude Platform (the other is SDK tracing). API tracing works by adding a telemetry destination, the place that the trace data is delivered to. A destination can be added in either of two ways: through the Admin API, or through the Console. It comes with a selection of workspaces, which is how she includes the headline assistant and the archive search while leaving out the third product.

Both routes for adding a destination, along with workspace selection, are explained at `https://platform.claude.com/docs/en/manage-claude/opentelemetry/api.md`.